**Bash tool and text editor tool**

The bash tool runs shell commands in a persistent session that maintains state. The text editor tool views and modifies text files so that Claude can debug, fix, and improve code. In the Claude API, both are Anthropic-schema client tools: Anthropic publishes their schemas and trains Claude on them, and your application runs each call and returns the `tool_result`.